**My understanding is that the month-end-closer roll-forward skill returns a table with references plus a pass/fail check. Correct?**

Correct. In the month-end-closer plugin of Anthropic's anthropics/financial-services repository, the roll-forward skill specifies two outputs. The first is the roll-forward table, the schedule running from beginning balance to ending balance, with a "ties to" column that cites the general ledger (GL) query or the document behind every line. The second is a foot check, which tests whether the beginning balance and the activity lines add up to the ending balance. That check reports pass or fail, and it gives the unexplained delta if there is one.